`/v1/agents`, `/v1/sessions` and `/v1/environments` are the endpoints to which the data handling terms of Claude Managed Agents (beta) apply. Two terms govern them. First, Managed Agents is not eligible for zero data retention (ZDR), with an exception for self-hosted Managed Agents under Legacy ZDR. Second, it is not eligible for HIPAA, a status that holds for all Managed Agents sub-features.